Fresh OAuth tokens have just come back for an editor at a local newspaper, and the developer's first draft puts them all side by side in one flat dictionary.

The Python SDK for Claude Managed Agents (beta) expects a nested shape when rotating an `mcp_oauth` credential, the OAuth login stored in a user's vault:

```python
client.beta.vaults.credentials.update(
    credential.id,
    vault_id=vault.id,
    auth={
        "type": "mcp_oauth",
        "access_token": "xoxp-new-...",
        "expires_at": "2099-12-31T23:59:59Z",
        "refresh": {"refresh_token": "xoxe-1-new-..."},
    },
)
```

The credential ID is the first, positional argument, while `vault_id` and `auth` are keywords. Within `auth`, three fields sit at the top level: `type`, `access_token` and `expires_at`, which is a timestamp. The `refresh_token` goes one level down, inside a `refresh` object. Sessions already running pick up the rotated tokens without a restart, because credentials are re-resolved periodically.